**Finding the Java SDK release for budgets, the advisor tool or sandbox memory**

Web search configuration for Managed Agents and memory for self-hosted sandboxes reached the Anthropic Java SDK on 2026-08-19, in release 2.57.0. Loading skills automatically from GitHub, pinning the inference location, the advisor tool and session budgets had all come twelve days before. Those four were introduced on 2026-08-07 by version 2.53.0.